`amount`, summed over every row of every page, should equal the single total that the Usage and Cost Analytics API returns when both group-by values are dropped. Rounding in the last few decimal places is the only expected gap. Grouping by project and project tag is in beta for Claude Enterprise. The Python SDK fetches all pages:

```python
from decimal import Decimal
import anthropic

client = anthropic.Anthropic()
month = dict(
    starting_at="2026-11-01T00:00:00Z",
    ending_at="2026-12-01T00:00:00Z",
    limit=1000,
)
cost = client.beta.organization.analytics.cost

grouped = cost.list(
    group_by=["claude_project_id", "tags.claude_project[cost_code]"], **month
)
print(sum(Decimal(row.cost.amount) for row in grouped))
for row in cost.list(**month):
    print(row.cost.amount)
```

Both printed values are in cents.